**I think of Claude as English text in, English text out, in short chunks. Out of date?** *Asking because I've got a long Portuguese equipment manual full of photos.*

That picture doesn't match the current models. Long-context handling, image processing and multilingual tasks are all areas where current Claude models excel. Claude Fable 5.2, Claude Opus 5.6, Claude Sonnet 5.6 and Claude Haiku 5.5 each have a 1M-token context window, and all four accept both text and images as input and have multilingual capabilities. The output side is text. Your manual touches all three strengths at once: it is long, it isn't in English, and its photos can go in as image input.